An organization's Owner has to act before admins on a Claude Enterprise plan can run reports on what work is getting done with Claude and what it costs. The feature is switched off to begin with, and turning it on is the Owner's job. Anthropic set this condition for smart reports when it announced their Enterprise beta on September 10, 2026.